A software consultancy is writing a one-page guide that tells its engineers what they can send to a shared zero-retention Claude workspace. The draft currently reads "any project, any content."

That line needs an exception if the workspace uses Enterprise Frontier Safeguards (EFS), the beta offering under which Anthropic doesn't retain prompts and responses and Sealed Safety Data goes to customer-owned storage. Protected health information (PHI) must not be sent to a workspace that uses EFS. EFS is not a HIPAA-eligible service, and it is not covered under an organization's Business Associate Agreement (BAA).

Zero Data Retention (ZDR) and customer-owned storage don't change this, and neither does having a BAA in place. The guide should state plainly: "Do not send PHI to this workspace." Any workload involving PHI has to be planned to run somewhere other than an EFS workspace.